# A conversation before turning on unattended eval rounds

Two engineers are preparing their Claude-based ticket classifier for the Claude API skill's hillclimb loop, which tries new variants of an app round after round.

**Mara:** We wrote our own Node eval runner last quarter. Do we throw it out for the skill's `runner-scaffold.mjs`?

**Dev:** No, an existing runner is kept. We only have to confirm that it has the scaffold's properties before the loop starts.

**Mara:** What does the scaffold have?

**Dev:** Besides its `--variant`, `--model`, `--reps` and `--timeout-s` flags, it has rep-aware filenames with resume, frozen-pairwise-reference handling, a read-only `_state.json`, jittered backoff, a per-case wall-clock ceiling, a served-model assertion, a failure sidecar and a harness-integrity gate. Ours lacks the gate.

**Mara:** How does the scaffold's version work?

**Dev:** A run with `--approve-harness` records a sha. It covers the runner, any lockfile beside it or in the directory we run from, and the files in `_state.json.harness_paths`.

**Mara:** Our grading helper is a separate module. Would an edit to it be noticed?

**Dev:** Only if it is listed in `harness_paths`. And a direct edit inside `node_modules/` would not register, since that directory isn't digested.

**Mara:** So the sha can't be what makes unattended rounds safe.

**Dev:** Right. It tells us that a digested file changed, and that is all it does. For unattended rounds the loop allowlists the runner command, and that allowlist entry is the security boundary. It deserves our closest review.

They add the gate, list the helper in `harness_paths`, and read the allowlist entry together.